**Choosing custom content documents for citations in the Claude API**

The citations feature of the Claude API's Messages API lets Claude point to the passages that support its claims. A chunk is the smallest unit Claude can cite, and the document type you send decides where chunks begin and end.

Plain text documents and PDF documents are both chunked into sentences automatically, which suits ordinary prose. Custom content documents are the type that puts citation granularity in your hands. Pick them for lists, transcripts, specially formatted text, or any case that needs more granular citations.

| Your material | Document type | Who sets the chunks |
| --- | --- | --- |
| Simple text, prose | Plain text | The API, by sentence |
| PDF with text content | PDF | The API, by sentence |
| Lists, transcripts, special formatting | Custom content | You, one text block per chunk |

To send custom content, set the `type` of the document's `source` to `content` and put a list of content blocks in the `content` field of that source. For a checklist, each item can be a block:

```json
{
  "type": "document",
  "source": {
    "type": "content",
    "content": [
      {"type": "text", "text": "Back up the database"},
      {"type": "text", "text": "Run the migration"}
    ]
  },
  "citations": {"enabled": true}
}
```

The API applies no further chunking to this list. The two text blocks are exactly two chunks, so "Run the migration" can be cited without the item before it. The same rule means that a whole checklist pasted into one block is one chunk, and Claude cannot cite a smaller part of it.